Writing an Anthropic federation rule for GitHub Actions, the rule that admits workflow runs to the Claude API under Workload Identity Federation, starts with knowing what GitHub's token says about a run. The issuer `https://token.actions.githubusercontent.com` appears in `iss`, and the chosen audience, such as `https://api.anthropic.com`, in `aud`. A value like `refs/heads/main` is in `ref`, and a trigger like `push` is in `event_name`. The token also carries `sub`, `repository`, `repository_owner`, `sha`, `workflow` and `actor`. These fields are the identity token's claims.